**`/usage` and `/feedback` in Claude Code 2.1.149**

`/usage` gained a per-category breakdown in Claude Code 2.1.149, showing what is driving limits usage across skills, subagents, plugins and per-MCP-server cost. `/feedback` was improved in the same version: its reports began including the conversation that happened before context compaction, which makes issues from earlier in long sessions easier to triage.